One phrase present and one phrase absent is the passing result when you verify a replaced connect token on a Claude Enterprise MCP tunnel that uses Docker Compose. After `docker compose up -d --force-recreate --no-deps tunnel-client`, the log needs to show `relay authenticated`. Seeing it isn't enough if an `at capacity` line is there too. In that case, or if `relay authenticated` never shows up, look up the cause among the tunnel client errors. To read the log, run `docker compose logs tunnel-client` from the install's deployment directory.